Thinking on the Claude API, the feature that lets Claude reason through a problem before answering, comes with an extra system prompt. The API itself adds this prompt for as long as thinking is active, and its purpose is to support the thinking. Anyone examining how usage is counted for a request with thinking active should know that this API-supplied prompt is present.